The `inference_geo` field of an agent's `model` object pins inference to one geo, and in Claude Managed Agents that pin does not survive a per-session `model` override that omits it. When a session is created with `agent_with_overrides` (the `agent` form that changes an agent's configuration for a single session), the override replaces the whole `model` object. With no `inference_geo` in the replacement, the pin is dropped for that session and inference follows the workspace's default geo. This Python call has that effect on a pinned agent:

```python
session = client.beta.sessions.create(
    agent={
        "type": "agent_with_overrides",
        "id": agent.id,
        "model": "claude-opus-5-6",  # no inference_geo: the agent's pin is dropped
    },
    environment_id=environment_id,
)
```